**`iss`, `aud`, `nonce`, and `auth_time` in Claude ID tokens**

`iss` in an ID token from signing in with Claude (a Beta Service) has the value `https://identity.anthropic.com/users`. `aud` holds the client ID of the app. `nonce` echoes whatever `nonce` the app put in its authorization request, and the claim is left out when the request had none. `auth_time` is the time of the person's most recent authentication to Claude.